**My understanding is that joining a Zoom Video SDK session from Flutter involves a signed token. Have I got that right, and which call does the join?**

That is correct. According to the workflow recommended by the Zoom plugin (a partner-built Claude plugin in Anthropic's knowledge-work-plugins GitHub repository), a Flutter app joins the session with a signed token, and the call is `joinSession(joinConfig)`. This join is the third of six lifecycle steps. It follows SDK initialization with `initSdk(initConfig)` and the registration of a `ZoomVideoSdkEventListener`, and it comes before the app starts its audio, video and share flows through helpers.